**Q: I'd like a Claude Code session on my laptop to message a session on my workstation. We use an Anthropic API key. Will that work?**

Not between two machines with that login. The feature is cross-session messaging, and it is available on every provider, but it is limited to the same machine on all of them except a Claude subscription. The same-machine limit covers the Anthropic Console, Amazon Bedrock, Claude Platform on AWS, both Google Cloud offerings, and Microsoft Foundry.

With your API key, sessions can message each other on one computer. On macOS and Linux, including Linux inside WSL 2, the feature requires Claude Code v2.1.224 or later. In sessions where it is enabled, `/list-agents` and its alias `/peers` are available.